PwC is the source of two statistics cited in the foreword of Anthropic's "The enterprise AI transformation guide for retail." According to PwC, 88% of executives planned to increase AI investment in their teams that year. The second figure concerns usage, with 53% of industries increasing their AI usage year-over-year. The foreword follows these numbers by noting that the path to AI transformation is still unclear for many retail leaders.